Preparing a talk for hospital administrators, a consultant wants a plain way to explain why a very smart agent can still fall short on routine office work. Anthropic offered a comparison in its January 22, 2026 article on Agent Skills. It asked who should file your taxes: a math genius working from first principles, or an experienced tax professional who has filed thousands of returns. Most people would choose the professional, for having the right expertise rather than for being smarter.

Anthropic said agents today are like the math genius. They are brilliant at reasoning through novel situations and can do amazing things with proper guidance, but they are often missing important context, can't easily absorb an organization's expertise, and don't automatically learn from repeated tasks. Anthropic presents skills, which package domain expertise for agents, as the bridge across this gap.